**`parse()` on a raw response (Claude API PHP SDK)**

`parse()` turns an HTTP response obtained through `->raw` into the normal result that the regular method would give. In the Claude API PHP SDK, methods under `->raw` differ in how they are called: they take a single array with the usual camelCase keys, such as `'maxTokens'`, and not named arguments. No `withRawResponse()` method exists in this SDK.

```php
$response = $client->messages->raw->create([
    'model' => 'claude-opus-5-6',
    'maxTokens' => 1024,
    'messages' => [['role' => 'user', 'content' => 'Hello']],
]);
$message = $response->parse();
```